**We're spinning up two new Google Cloud projects that call Claude. One is for the security group, which needs our Anthropic programs, and one is for marketing experiments, which doesn't. Link both?**

Link the security group's project and leave the marketing one unlinked. A link proves that you administer a particular AWS account, Google Cloud project, or Azure subscription, so that your organization's programs can apply there. Whenever you start to use Claude in another account that needs the same programs, you link that account as well. The reason to skip the marketing project is that programs you're already approved for can apply once an account is linked. Only the accounts that should have those programs belong on your linked list, and only Anthropic can unlink one afterward.